**Before and after Claude at AirOps: a comparison**

AirOps, a startup that builds content tools for AI search visibility, uses Claude both to power customer agents and as its own team's working tool. The table compares earlier and later practice as reported in Anthropic's case study.

| Area | Earlier | Later |
|---|---|---|
| Product | A workflow builder, starting from Claude's API | An agent runtime on Claude and the Claude Agent SDK |
| Time to quality, per CEO Alex Halliday | 60 hours | 5 hours |
| Engineering focus, per Halliday | Rerouting LLM calls, updating schemas, orchestration configurations | Output quality and the human-to-agent experience |

The product changed because of scale. With the workflow builder, a human had to find the underperforming page, decide on an action, trigger the workflow and check the output. This suited dozens of pages but not thousands of pieces of content spread over multiple brands and channels. Halliday called previous orchestration frameworks brittle, with setup decisions that sometimes required full refactors. The first SDK prototype reached production in weeks.

Internal creative work changed as well. AirOps built an org-wide skill covering its full visual and web design system, so any team member can generate on-brand assets, slide decks and one-pagers without filing a design ticket. While creating, every employee can reach brand voice and visual guidelines, product knowledge and knowledge base content through the AirOps MCP connector.

Polled about Claude Enterprise and Claude Code, the team agreed on a 2x productivity increase, with savings of 20 to 40 hours per person per week. One respondent completed two weeks of work in one; another logged 15 to 20 weekly hours in Claude Enterprise plus 40 in Claude Code.